A `values.yaml` written for programmatic access can omit the tunnel domain, while one written for manual provisioning cannot. In the MCP tunnel Helm chart (MCP tunnels are in research preview on Claude Platform), programmatic mode has `setup.enabled` set to true, and the proxy receives the domain through a `-tunnel-domain` flag that the chart fills from the Secret. Manual mode, with `setup.enabled` false, has no such injection. The operator looks up the domain on the tunnel's Claude Console detail page and enters it as `gateway.config.tunnel_domain`.